**MCP Connector credential type in Claude Tag**

**MCP Connector** is a credential type for Claude Tag custom connectors in which an admin signs in once and the agent then acts as that account. Its picker offers a fixed set of providers, plus the remote MCP connectors that the organization has added on claude.ai. Those remote MCP connectors can use fixed headers instead of a sign-in. The type has a firm limit: it can't connect other OAuth APIs, meaning ones outside the fixed providers and the organization's remote MCP connectors.